# Default credential hiding in the Claude Code sandbox: the `preset` key

Claude Code can run shell commands inside a sandbox, and by default those commands cannot read common credential locations such as `~/.ssh` and `~/.aws`. The setting `sandbox.credentials.preset` controls this. It is a string, it belongs in user settings (`~/.claude/settings.json`) or in the managed settings that an organization deploys, and it requires Claude Code v2.1.341 or later.

## The two values

`"standard"` is the default and hides the locations. A `filesystem.allowRead` entry can open one of them again, and some Claude Desktop sessions leave the locations readable even when `"standard"` is set explicitly.

`"none"` leaves the locations readable, and that includes the files holding Claude Code's own sign-in token:

```json
{
  "sandbox": {
    "credentials": {
      "preset": "none"
    }
  }
}
```

## How managed settings change the picture

Two rules give an organization the final word:

- If the `filesystem.allowManagedReadPathsOnly` setting is on, Claude Code honors `"none"` only from managed settings. The example above, placed in a developer's `~/.claude/settings.json`, would then not be honored.
- If managed settings set `preset` to `"standard"`, only managed settings can turn on `filesystem.disabled`.

## An interaction with masking

The neighboring key `sandbox.credentials.files` can mask a file, which means that sandboxed commands read a placeholder copy, called a sentinel, in place of the real content. On Linux and WSL2, masking a file that sits in a directory hidden by default can make the rest of that directory readable. Someone who masks one file under `~/.aws` should therefore not assume that its neighbors remain hidden.